Three of Zoom's four OAuth flows work without a redirect URI. A developer building on Server-to-Server (S2S) OAuth, the Chatbot flow or Device Flow does not need one, even though Device Flow does involve a user authorizing the app. The exception, according to the OAuth flows guide of the Zoom plugin for Claude in Anthropic's knowledge-work-plugins repository, is User OAuth, where the redirect URI is required.